**The `fhir` skill**

`fhir` is a provider skill in Anthropic's Claude for Healthcare plugin. It connects to the FHIR R4 endpoint of an electronic health record (EHR) system using SMART on FHIR, then pulls a patient's chart and notes. The plugin is provided for evaluation against test or sandbox systems; its FHIR connector is read-only by default, and the README warns against pointing the opt-in write tools at a production EHR.